**Planning a first load of engagement data from the Claude Enterprise Analytics API. What are the oldest and newest dates I can ask for?**

The oldest is January 1, 2026, since data is available for dates on or after that day.

The newest depends on the time. The engagement and adoption endpoints (user activity, summaries, projects, skills, connectors) return a per-day snapshot for the date you specify. A day's data is typically available by about 13:00–13:30 UTC the following day, a 1-day lag. Until then, the most recent available day is usually 2 days before the current UTC date. At 06:00 UTC on March 12, that usually means March 10, with March 11 arriving in the early afternoon UTC. These times are typical, and data arrives later when an upstream pipeline runs late.